# Worked Example: Changing One Tag on a Project with the Claude API

Suppose a project has two tags, each a key with a value: `team` is set to `research`, and `stage` is set to `draft`. These keys and values are made up for the example. The goal is to change `stage` to `final` without disturbing `team`. Two beta organization endpoints of the Claude API are involved, Get Project Tags and Update Project Tags.

**Step 1: Look at the current tags.** Call Get Project Tags, putting the project's ID in place of `{claude_project_id}`:

```
GET /v1/organizations/apps/projects/{claude_project_id}/tags
```

This request retrieves the project's tags, which at this point are `team` and `stage`.

**Step 2: Send the change.** Update Project Tags uses the same path with the POST method:

```
POST /v1/organizations/apps/projects/{claude_project_id}/tags
```

Name only `stage` in the request, with the new value `final`. There is no need to repeat `team`, because Update Project Tags merges its changes into the tags the project has. The Claude API reference states the rule this way: "Values for keys you don't name are kept."

**Step 3: Check the result.** Repeat the GET request from step 1. The `stage` tag now has the value `final`, and `team` still has the value `research`.

**If a tag needs to be removed.** Update Project Tags handles removal as well as setting, so taking a tag off the project also goes through the POST request shown in step 2. Omitting `team` from an update would not remove it, since any key left unnamed holds on to its existing value.